The CoCounsel Legal connector's Usage Terms place responsibility for configuration on the user. Those terms prohibit making Thomson Reuters content available to other third-party professional AI tools, such as services built primarily for AI-based legal or tax work, and the user must set up the connected environment so that the content is not routed or exposed to any such tool. That duty includes not relying on any "always allow" or "auto-approve" setting that would permit the exposure.